**Direct agreement: the shared requirement for end-customer ZDR**

A direct agreement between your company and an end customer (one of your own customers on a product built with Claude) is part of both paths to eligibility for zero data retention (ZDR). One path is appearing on Anthropic's eligibility list; the other is meeting criteria that Anthropic has approved in writing. Each path counts only when the direct agreement exists. On the models that Claude Platform's eligibility check covers, don't begin serving anyone outside these paths with ZDR.